**`ZOOM_APP_REDIRECT_URI` in the Hello World Zoom App**

`ZOOM_APP_REDIRECT_URI` is a variable in the `.env` file of the Zoom plugin's Hello World Zoom App quick start. Its value is the https URL of the ngrok tunnel followed by the path `/auth`. The developer sets it after starting ngrok and before starting the server with `npm run dev`. The hostname `abc123.ngrok.io` below is a placeholder for the address that ngrok actually assigns.

```ini
ZOOM_APP_REDIRECT_URI=https://abc123.ngrok.io/auth
```